Kwame's Claude Code plugin reaches two things: a web service that wants a secret key, and a Python program on his laptop that needs a database address.

The `mcp-integration` skill in plugin-dev (anthropics/claude-plugins-official) gives a pattern for each kind of MCP (Model Context Protocol) server. Token-based authentication puts a static or environment-variable token in `headers`, and the required variables should be documented in the README:

```json
{
  "type": "http",
  "url": "https://api.example.com",
  "headers": {
    "Authorization": "Bearer ${API_TOKEN}"
  }
}
```

A stdio server, which runs as a local process, receives configuration and credentials through `env`:

```json
{
  "command": "python",
  "args": ["-m", "my_mcp_server"],
  "env": {
    "DATABASE_URL": "${DB_URL}",
    "API_KEY": "${API_KEY}",
    "LOG_LEVEL": "info"
  }
}
```

The `${...}` values are substituted from the user's shell.